**Matching a need to the Tavily connector: a decision guide**

Tavily is a web-access connector for Claude, offered through the Claude marketplace. The questions below compare common needs with what its listing states.

**Do answers need to rest on current information?** The listing says Tavily can be used to ground answers in live data.

**Is token usage a concern?** Tavily's listing says token usage can be optimized by extracting relevant content. Extraction is the method it names for this, and `tavily_extract` is among the connector's tools.

**Which security features are named?** There are two, both presented in the listing as built in: redaction of PII (personally identifiable information) and protection against prompt injection. These are the listing's claims about Tavily.

**Which tools come with the connector?** Five are listed, in this order: `tavily_search`, `tavily_extract`, `tavily_crawl`, `tavily_map`, and `tavily_research`.

As an example, consider a developer who wants Claude to answer from live web data while keeping token usage in check. Both needs match uses that Tavily's listing names directly: grounding in live data for the first, and extraction of relevant content for the second. If the same developer asks what protections are included, the listing's answer is PII redaction and prompt injection protection. If the question is what Claude gains by way of tools, the answer is the five `tavily_` tools named above.